**I always thought a Kubernetes RuntimeClass only picks the container runtime. So where does self-hosted Claude Managed Agents decide which nodes `runc` sandboxes land on?**

In that same RuntimeClass. For self-hosted Claude Managed Agents sandbox pods, the RuntimeClass selects two things: the runtime and the nodes. The `handler: runc` line chooses `runc`, the standard container runtime, and the `scheduling` block chooses the nodes through a `nodeSelector` and a toleration on `cma.anthropic.com/sandbox-node`. Leave that block in place. If it is removed, sandboxes can run beside your other workloads, which breaks the requirement that `runc` sandbox nodes hold sandboxes alone. The risk is concrete, since agents' commands under `runc` share the node's kernel and a kernel flaw can expose every pod on the node.